**Q: Out of the box, whose machine runs the tool calls for a Claude Managed Agents agent? And can that be my machine?**

By default, the tools execute in cloud sandboxes that Anthropic manages. You can change that with a self-hosted sandbox, which is an environment created with `config={"type": "self_hosted"}` in the Python SDK. Tool execution, files and network egress then sit on infrastructure you control.

Only the sandbox moves. Anthropic continues to run the agent, and each tool's input and output still travels to Managed Agents on Anthropic's side, because the model needs those results to choose its next step. Self-hosted sandboxes are in beta (header `managed-agents-2026-04-01`) on the Claude API, Claude Platform on AWS, and Claude Models on Google Cloud (Anthropic managed).